Whether a person works in Claude.ai or in Claude Code, adding single-cell RNA-seq quality control to Claude starts with downloading a ZIP file. Claude.ai users upload that zip file, while Claude Code users extract it on their own computer into a new folder under `~/.claude/skills/`. The skill delivered through this download is single-cell-rna-qc.